**`client.json` and per-server OAuth fields (MCP Inspector TUI)**

`~/.mcp-inspector/storage/client.json` holds the install-wide OAuth settings that the MCP Inspector TUI, the Inspector's terminal interface, reads: the Client ID Metadata Document (CIMD) and enterprise identity provider (IdP) settings. The web client's **Client Settings** dialog writes this same file. To use a different one, pass `--client-config` or set `MCP_CLIENT_CONFIG_PATH`.

Per-server OAuth fields come from elsewhere. The static client id and secret, the scopes and the enterprise-managed flag sit in the catalog, the file of server entries, and the TUI applies them automatically.